An immunologist at a university lab will run research tests on samples from a drug trial, and a partner lab will handle the gene sequencing. She asks the protocol author what must be written down about this arrangement.

The author turns to "Special assays or procedures required" in Section 8.2 of the clinical trial protocol template in the anthropics/healthcare clinical-trial-protocol skill. Its examples are immunology assays, pharmacokinetic studies, flow cytometry assays, microarray and DNA sequencing. For research laboratory assays, the protocol includes the specific assays and the estimated volume and type of specimen needed for each test. Since more than one laboratory is involved, it also specifies which assays each one will do.

Special instructions for preparing, handling, storing and shipping specimens are explained briefly in the protocol. The detailed discussion goes in the study's MOP, a separate document.